**Reference card: effort and token limit for Claude Opus 5.6 across SDK languages**

Teams that call the Claude API from several languages meet the same two settings under different spellings. Effort is the main control for how much Claude Opus 5.6 thinks. The token limit caps a turn's output, thinking included.

| Setting | API name | Java, PHP | C#, Go |
| --- | --- | --- | --- |
| Effort | `output_config.effort` | `outputConfig.effort` | `OutputConfig.Effort` |
| Token limit | `max_tokens` | `maxTokens` | `MaxTokens` |

**Starting value for effort.** Begin at `medium`, which is also the default for Claude Opus 5.6.

**Choosing a final value.** A level name doesn't correspond to the same amount of thinking on Claude Opus 5.6 as on Claude Opus 5.5, so results gathered on the older model can't settle the choice. Run your own tasks at several levels, with `low` among them, and compare three things for each level: quality, tokens, and cost per task.

**Token limit for agentic coding.** Use 128,000 and stream the response. The thinking that Claude Opus 5.6 does is counted against the limit whether or not it is returned to you, which means a smaller value can cut off a long turn.

A request body for a coding agent would include these fields, with the response streamed:

```json
{
  "max_tokens": 128000,
  "output_config": {"effort": "medium"}
}
```

A Go or C# service sets the same values through `MaxTokens` and `OutputConfig.Effort`, and a Java or PHP service uses `maxTokens` and `outputConfig.effort`.